**Troubleshooting the Claude Cookbook knowledge graph notebook (Python)**

*Querying raises "No text block in response".* The notebook's query function calls the Messages API with `claude-sonnet-5-5` through the Anthropic Python SDK and extracts the answer like this:

```python
text_block = next((b for b in response.content if b.type == "text"), None)
if text_block is None:
    raise ValueError(f"No text block in response (stop_reason={response.stop_reason})")
return text_block.text
```

The error means that no content block had the type `"text"`. The message reports the response's `stop_reason`, so read that value first.

*Recall went down after entity resolution.* Entity resolution merges variant names into one canonical name, recorded in the mapping `alias_to_canonical`. The evaluation cell scores the raw extracted entities and the same entities after that mapping, side by side, against hand-labeled gold names. Resolved recall rises when the canonical form matches gold verbatim or is known to the scorer's alias map. It can fall when the resolver picks a verbose form that the alias map does not cover, such as "Neil Alden Armstrong", because a name that matched gold before resolution no longer matches afterward. The resolver is not at fault; this is a scoring artifact. Extend `alias_map.json` whenever you see a canonical form that the scorer does not recognize.

*No relation scores appear.* The notebook cell covers entities only. Relations are scored by a standalone script, run from the repo root:

```
uv run python capabilities/knowledge_graph/evaluation/eval_extraction.py
```

*A relation with the wrong predicate counted as a hit.* The script compares only (source, target) pairs and disregards how the predicate is worded. Treat its relation recall as an upper bound.